**I assumed `egress.gateway_key_file` was the private key belonging to the CA certificate. Have I got that right? This is for self-hosted Claude Managed Agents.**

The two file settings have separate jobs. `egress.gateway_key_file` (`CMA_EGRESS__GATEWAY_KEY_FILE`) is the path of a file holding the key that the egress gateway presents to the server. `egress.ca_cert_file` (`CMA_EGRESS__CA_CERT_FILE`) is the path of the PEM certificate of the gateway's certificate authority.

Both take a file path, not the content itself. Neither has a default, and both are required once you set `egress.gateway_enabled: true`, as is `egress.gateway_proxy_address`. The opposite rule applies while the gateway is disabled, which is the default state: setting either path then keeps the server from starting.